A cosmetics brand's developer needs an organization ID for Terraform and reaches for the one from the Claude Console organization behind its skincare quiz app. The goal is to manage Claude in the company's Slack channels from the same repository.

That ID belongs to a different organization. A Claude Console organization is separate from a Claude Enterprise organization, and the beta Claude Tag API is available to Claude Enterprise organizations only.

To find the right value, the developer signs in to claude.ai with the Claude Enterprise organization active and opens **Settings > Account** (https://claude.ai/settings/account). The page shows it as **Organization ID**, and it goes into the provider block's `organization_id`. An Enterprise Admin API key for that organization is also needed.

Managing both organizations from Terraform is possible through the Anthropic provider's multiple identities, with one provider block for the Console organization and another for the Enterprise organization.